**Does my request's `max_tokens` limit the advisor too?**

*I set `max_tokens` to 4096 and assumed the executor and the advisor share it. Same assumption for the task budget.*

Neither is shared. On the Messages API, the request-level `max_tokens` limits only the output of the executor, the model performing the task. It puts no bound on the separate sub-inference that the beta advisor tool runs on the advisor model. To limit the advisor's output, add `max_tokens` to the advisor tool definition, the `tools` entry of type `advisor_20260301`.

A task budget applied to the executor works similarly: tokens the advisor uses are not deducted from it. Managed Agents differs, since its `advisor` setting has no `max_tokens` option.